**All** and **Archived** are the filter settings under which the Claude Console's MCP tunnels list displays archived tunnels. Archiving permanently stops a tunnel from accepting connections, yet its entry remains visible with either filter applied. An MCP tunnel routes traffic to MCP servers that run in a private network. On Claude Platform the feature is in research preview, and trying it requires requesting access.